Reusability is one of the design goals in the UI State and Components Specification of the email-agent demo, found in the anthropics/claude-agent-sdk-demos repository. It means that multiple components, the React views shown in the chat interface, can render the same UI state in different ways. The specification's architecture shows a chart, a table and a timeline all reading from one UI state, which is persistent structured data kept in the database.